Both sides of a tool call have a hook in the Honeycomb plugin, the observability plugin for Claude that is designed to complement the Honeycomb MCP server. The hook that runs after a tool call is `PostToolUse`. Its counterpart, which runs before a tool call, is `PreToolUse`, making two hooks in total.